**Five workers, one session budget. Does each get a fifth?**

No such split exists. Claude Managed Agents (beta) treats the budget of a multiagent session as one cap shared by every thread, and it offers no per-thread caps. All five workers and their coordinator draw on the same amount, with nothing reserved for any one of them.

As the cap is reached, threads pause independently of one another. Each paused thread shows `stop_reason: budget_reached` on its `session.thread_status_idle` event. Because the pauses are not simultaneous, you may see one worker already stopped while another completes the request it had in flight. A client should track the pause per thread, using `session_thread_id`, and not assume the first pause means everything has gone quiet.